**Worked example: publishing a skill through review in Claude**

Priya belongs to an organization on a Claude Enterprise plan that requires review of published skills. She has created a skill, a workflow that Claude follows for weekly status reports, and wants it in the organization's library. Publishing is available on both Team and Enterprise plans.

**Submitting.** She opens the skill and clicks "Publish to org." Because review is required, she picks how she would like the skill offered: Available to install, Installed by default, or Required. She selects Installed by default, adds optional release notes for the reviewer, and submits.

**Waiting.** The skill's status reads pending. Priya can go on using and editing her own copy in the meantime, and she could withdraw the submission if she changed her mind.

**Review.** The reviewer is an owner or someone with permission to review requests. He sees Installed by default preselected, but that is only Priya's proposal, and he is free to change it. He also decides the audience: everyone or specific groups. If he wanted revisions, the skill would show changes requested along with his note. Here he switches the offer to Available to install, chooses everyone, and approves. Priya receives an email, and the status becomes published.

**Updating.** From this point the organization manages the skill. A month later Priya improves the report format, and to deliver the improvement she publishes again. The new version enters the same review, and colleagues who use the skill keep running the approved version until the update is approved.